Karim, a data analyst, uploaded a plugin that bundles a small compiled program. It came back with a warning label, and he assumed that he had been locked out of it.

The label was **Caution**, one of the results of skill scanning in Claude Desktop on third-party (3P), the feature that checks user-added skills and plugins for malicious content. A user can still use a skill or plugin that is marked **Caution**.

The result has two possible meanings. The scan may have found something that could be unsafe but couldn't confirm that the skill or plugin is unsafe. Alternatively, in Claude Desktop 20.3155.0 or later, the skill or plugin may contain certain files that the scan can't open, such as programs. Karim's bundled program fits the second meaning if he is on that version or later, but the scan hasn't confirmed that the program is safe.